A platform engineer has wired her team's Claude Code sessions into their observability backend. Events arrive on schedule, yet wherever she expects to read what a developer typed, the text has been blanked out, so she cannot tell which kinds of requests lead to long sessions.

Nothing is broken. Claude Code redacts user prompt text from OpenTelemetry traces and logs by default. The environment variable `OTEL_LOG_USER_PROMPTS`, set to `1`, includes the prompt text.

Placement matters. The variable has to come from the shell, user settings, or managed settings. Claude Code ignores it in project and local settings, apart from values that turn it off, so committing `1` to the repository's project settings would change nothing. For her own sessions she adds it under `env` in `~/.claude/settings.json`:

```json
{
  "env": {
    "OTEL_LOG_USER_PROMPTS": "1"
  }
}
```